**Q: I assume I need to build the leave register file myself before the employment-legal log-leave skill can record anything. Is that right?**

No, there is no need to create it first. The log-leave skill, part of the Employment Counsel plugin in Anthropic's claude-for-legal repository, instructs Claude to create the file if it doesn't exist. Each new leave entry is written to this path:

```
~/.claude/plugins/config/claude-for-legal/employment-legal/leave-register.yaml
```

The skill doesn't define a layout of its own for the entry. It tells Claude to use the leave register format from the leave-tracker agent. A first run of `/employment-legal:log-leave` can therefore start with no register at all and end with a `leave-register.yaml` that holds the new leave.